**Q: Setting up a deployment through chat is painful. "Which region?" "What instance size?" "Enable autoscaling?" One question at a time, forever. Can an MCP tool just show a form?**

It can, through MCP Apps, which let a Model Context Protocol server return an interactive HTML interface that appears in the chat. A deployment involves dozens of interdependent choices, and an MCP App puts them in a single form where the user sees every option together. The form can supply defaults and validate entries, so the question-by-question exchange about region, instance size and autoscaling goes away. MCP Apps is an extension to the core MCP specification, so the form appears only where the host client supports it.